**Glossary: terms behind repository skill discovery in Claude Managed Agents**

These definitions cover Claude Managed Agents (beta). On Amazon Bedrock, skills come from folders, without the Skills API or a GitHub repository.

**Repository skill.** A skill, meaning a directory containing `SKILL.md`, that is found in a repository mounted on the session through a `github_repository` resource. It loads without review, so only trusted repositories should be mounted.

**Discovery.** The one-time scan at session start. It covers the root `.claude/skills` directory alone. A file at `skills/code-review/SKILL.md` is outside `.claude` and is not discovered.

**Announced skill.** A skill that the agent is told about at session start through three details: name, description, and sandbox path. The `SKILL.md` itself, with any scripts and resources it ships, is read when a task matches.

**Nested skills directory.** A `.claude/skills` directory somewhere below the root, such as in a package subdirectory. Its skills aren't announced at the start, but they can surface after the agent reads files in that subtree.

**`read` tool.** A member of the agent toolset, enabled by default, that discovery depends on. Disabling it means the agent gets no repository skills.

**Cloud sandbox.** The only kind of sandbox where discovery runs. Self-hosted sandboxes don't support GitHub repository resources.

**Attached skill.** A pre-built or uploaded custom skill listed in the agent's `skills` array.

**Name collision.** The case where a repository skill is named like an attached skill or like a skill in another mounted repository. Neither is dropped. The agent receives both, and each comes with its own path.